Noor coordinates training at a consultancy and wants to plan follow-up sessions. For that she needs activity in the firm's Anthropic organization broken out person by person. The developer helping her, who writes Rust, first tried the call that lists the organization's people and got user records, not activity records.

The fitting call is the users list under analytics, a beta method of the Anthropic Rust SDK:

```rust
// params: UserListParams
client.beta().organization().analytics().users().list(params)
```

It sends `GET /v1/organizations/analytics/users`, and the awaited result is `Page<BetaAnalyticsUserActivity>`. The `analytics()` step in the chain makes the difference. Without it, `client.beta().organization().users().list(...)` sends `GET /v1/organizations/users` and returns `Page<BetaOrganizationUser>`. Both methods take a parameter type named `UserListParams`.